`role`, `previous_role` and `invitee_user_id` describe the change on a `claude_artifact_invite_role_updated` activity in the Compliance API feed (`GET /v1/compliance/activities`), which records a new access level for an outside email invitation to a Claude artifact. `role` is the level the invitation grants after the change, for example `reader`. `previous_role`, an optional field, is the level it granted before, for example `commenter`. `invitee_user_id` is the tagged user ID of the outside account that had accepted, and it is absent as long as the invitation is pending.